**Telling Anthropic about your EFS buckets and keys**

After a platform creates its Cloud Storage buckets and optional key in Google Cloud, Anthropic still has to be told to use them for Enterprise Frontier Safeguards (EFS, beta) traffic to Claude. One call, made with admin access, carries both: buckets go under `storage` and registered key IDs under `cmek`, each listed by region name such as `us`. That call belongs to the data controls API, shown here with the Python SDK:

```python
client = anthropic.Anthropic()

client.beta.organization.providers.google.projects.data_controls.update(
    "123456789012",
    storage={
        "type": "enabled",
        "buckets": {
            "us": {
                "project_number": "BUCKET_PROJECT_NUMBER",
                "bucket_name": "YOUR_BUCKET_US",
            },
        },
    },
    cmek={
        "type": "enabled",
        "external_key_ids": {"us": "ekey_011CZkZFr7KpXc4nMgSvQh3w"},
    },
)
```